**Q: I figured I'd have to list each tool as enabled before Claude could use anything on my MCP server. Is that so?**

It isn't. In Claude's MCP connector, a beta feature of the Messages API, an MCPToolset with neither `default_config` nor `configs` enables all tools on the remote Model Context Protocol (MCP) server. The entry in `tools` can be this small:

```json
{ "type": "mcp_toolset", "mcp_server_name": "example-mcp" }
```

The `mcp_server_name` value must match a `name` in `mcp_servers`. This minimal toolset also replaces a server definition that had no `tool_configuration` under the deprecated `mcp-client-2025-04-04` version, where all tools were likewise enabled. Add `default_config` or `configs` when you want an allowlist, a denylist, or per-tool settings.